Setting `autoModeEnabled` to `false` in Claude Desktop on 3P with Amazon Bedrock doesn't end every provider review. From version 19.39161.1, Claude tab sessions, scheduled task runs and chats with advanced file analysis on still have shell commands and sub-agents reviewed, and their requests carry session details like folder paths and a user name. No app setting disables this. Only the main conversation on earlier models (Claude 3, 3.5 and 3.7, Claude Opus 4 and 4.1, Claude Sonnet 4 and 4.5) skips it. This is the provider review of **Manual** mode.